**Recent news with citations, or the complete text of a known PDF**

One user asks about events that happened after Claude's knowledge cutoff and wants sources cited. Another points to a particular PDF report or webpage and wants its full content retrieved. In the Claude API, Anthropic's infrastructure can run the tool for either case, so your application needs no handler. The first request suits the web search tool, and the second suits the web fetch tool; both are server tools.